**Which multiagent abilities are on by default in Managed Agents**

An agent in Claude Managed Agents (beta) can run background programs of many agents, delegate tasks to other agents, and consult a model for guidance. The first two are enabled by default and the third is disabled. Their settings are `workflows`, `subagents` and `advisor`, all inside a `multiagent` block of type `multiagent_20261001`, and each one is toggled separately. Up to 20 agents go in `workflows.predefined_agents`, and up to 20 go in `subagents.predefined_agents`. Delegation also covers agents that the agent defines itself. The advisor takes a `model` and has no agent list. Amazon Bedrock supports neither the type nor advisor models.